A green badge on the internal page of a hiking-route recommender lights up whenever today's check finds no sign of Anthropic staff viewing the app's data. The developer is deciding what caption to put under it.

The check reads the Compliance API Activity Feed on Claude Platform for `anthropic_access` events, which Access Transparency creates when someone at Anthropic views your data. Finding none means that the feed shows no access by Anthropic personnel, for everything Access Transparency covers. It doesn't cover every piece of data in an organization.

Timing limits the claim too. An event can arrive as late as 2 business days after the access, so a view from yesterday may still be missing. An accurate caption says: "No recorded access to covered data; the last 2 business days may be incomplete."